`A permission rule or a hook in this session applies` is a cause that Claude Code's `/ship` command gives for not committing or pushing on GitLab, Bitbucket, or Azure DevOps. Either a permission rule asks about a command such as `git push`, or a hook on shell commands comes from managed settings, an agent, a skill, or a similar source. If Claude offers to push once the review is done, accept, open the merge request or pull request, and type `/steward` to start a watch, Claude's ongoing work on it. Without that offer, push the branch yourself. Some hooks block a watch too.